Sachi Shenoy is Chief Data Officer at Pacific Community Ventures (PCV), a community lender that surveys small business workers with its Claude-powered voice tool AIKKA. On the practice of returning anonymized worker feedback to employers, Shenoy said in Anthropic's customer case study: "Being able to share that feedback back with business owners has been game-changing for them."